**Choosing a TRES report versus producing one**

A user of the TRES Finance plugin for Claude Code may know only that they want some data out of TRES. In that case the plugin's instructions send Claude to tres-report-advisor, which recommends the right report, before anything is generated. Once the report is settled, or when the request is already clear ("run a report", "export", "generate a report", "create a report", "give me a CSV/XLSX of"), the work falls to tres-report-create, which is meant to fire on any report creation request.